**Q: At the start of a latency project on our Claude app, I set a minimum quality score. My teammate says the eval hill-climb loop only requires staying within noise of the baseline. Who's right?**

You are. Your teammate is describing the hill-climb loop's own quality guardrail, but when latency is the goal, the latency optimization rules take precedence over the loop's. The bar a faster configuration must meet is the one you set for the latency work. "Within noise of baseline" and that bar are the same thing only when no bar was given, and you gave one. The precedence covers more than the bar: the tasks that the latency work set aside, and its final re-run, also apply while you iterate.